A developer who has been using `code_execution_20250825` for Bash and file work may go on to pair code execution with the Claude API's current web tools. That older version falls below what those tools need. The required code execution version is `code_execution_20260120` or anything newer, and the requirement comes from web search (`web_search_20260209` and later) and web fetch (`web_fetch_20260209` and later).